**Which guidance comes last in a Slack channel's combined text?**

The channel's own text comes last. Ahead of it sits the workspace's text, and ahead of that the text from the organization's Slack defaults, each separated from the next by a blank line. Nothing written at a broader level is dropped because a nearer level also has guidance. When none of the levels holds any, `null` is what applies. This joining rule belongs to `instructions`, the standing-guidance setting of the beta Claude Tag API for Claude Enterprise organizations.